Building request bodies by hand in JSON, a developer at a commercial paint distributor reaches an unfamiliar step. Claude's analysis script has paused to ask for customer revenue, and the backend must now send the rows back.

This is a pending call in programmatic tool calling, the Claude API feature that lets Claude invoke tools from code in a code execution container (`code_execution_20260120` or later). The answer is a `user` message whose `content` array contains the result and nothing else. Its `tool_use_id` carries the ID of the call being answered:

```json
{
  "role": "user",
  "content": [
    {
      "type": "tool_result",
      "tool_use_id": "toolu_01",
      "content": "[{\"customer_id\": \"C1\", \"revenue\": 45000}]"
    }
  ]
}
```

Adding a second element such as `{"type": "text", "text": "What should I do next?"}` to that array makes the message invalid. Text cannot accompany results for programmatic calls, even in last position.